**I'm new to Projects in Claude Code and a banner just appeared saying "Claude's replies aren't getting through". Will restarting kill the threads I have running?**

Your threads aren't affected by a restart. That banner shows in the project conversation, the main chat where Claude coordinates the project's threads, and it has a **Restart Claude** button you can click. The same action is available under **Project settings > Advanced**: find the **Restart Claude** row and click **Restart**. Claude then reconnects to the conversation. There is one cost to know about: any reply Claude was in the middle of writing is lost. Projects are in public beta.